**Decision guide: the math teacher plan is too long**

The `k12-lesson-differentiation` skill (anthropics/k12-teacher-skills) caps its math teacher plan, `id: teacher_plan`, at 3 pages, roughly 1,200 rendered words. Its math reference determines where cuts go.

**Does a Worksheet tasks cell restate what the worksheet says?** This is the overrun the reference calls most common. The row, written last from each tier's final worksheet, should only name the printed tasks in order. Shortening it must not lead to copying one tier's cell into another or listing anything unprinted.

**Is Tier Design within its limits?** It should be one table with the columns Below (Group A), At (Group B) and Above (Group C), not three labeled paragraph stacks. Scaffolds / extension allows 25 words per cell and Worksheet tasks allows 40. Conferring move holds one specific prompt per tier, and Grounded in is the remaining row.

**Does the Differentiation Overview quote a standard in full?** It should be one paragraph of 3 sentences at most, citing the prerequisite and forward standards by code and short gist. The citation is preferably a state standard from the Learning Commons Knowledge Graph, when the state is known and the graph has it, ahead of a footnoted CCSS proxy or a concept-level fallback. The Learning Objective above it stays as the source lesson had it, the same for all tiers.

**Is the plan still over?** The closers (Flexible Grouping, Why this works, Next Steps) are touched only after the tier sections and overview are tightened. Flexible Grouping is already compact: one placement-signal bullet of up to 15 words per tier, one sentence of evidence basis and a note that groups are revisable after the formative check.

**Can a rationale section go?** No. "Why this works (1)" and "Why this works (2)" are required.